Testing students on any topic, beyond what the curriculum prescribes, and credentialing them for what they know is an eventual goal for which assessment is only the starting point. The vision belongs to Pratham co-founder Madhav Chavan. In his view, AI tools such as Claude open a way to reimagine learning for students who lack advanced educational resources, and Pratham's practice assessment system, the Anytime Testing Machine, will let children verify and authenticate knowledge that goes past their textbooks.